**External key configs in the Claude API (beta)**

An external key config is a record that tells Anthropic's platform where a CMEK (customer-managed encryption key) lives in an outside key management service (KMS) and how to authenticate to it. The beta Create External Key endpoint of the Claude API, `POST /v1/organizations/external_keys`, creates such a record, and the organization that makes the call owns it. The endpoint accepts an optional `anthropic-version` header.

The heart of the request body is `provider_config`, which carries the KMS provider's identity and auth coordinates. It comes in three forms:

- `BetaAWSExternalKeyConfig` for AWS
- `BetaGCPExternalKeyConfig` for Google Cloud
- `BetaAzureExternalKeyConfigParam` for Azure Key Vault

The three remaining body parameters, `display_name`, `geo` and `user_profile_id`, are optional.

A successful call returns a `BetaExternalKey` object. Its `type` is `"external_key"`, and it has the fields `id`, `attachment`, `created_at`, `updated_at`, `display_name`, `geo`, `provider_config` and `user_profile_id`, the last of which is null when the key is not bound to a user profile (a record that stands for one of your customers). The `id` is a tagged ID that starts with `ekey_`, although on Claude Platform on AWS it can be the ARN of an AWS KMS key instead.

Configs are scoped to the organization, and Workspaces attach to them. From the moment any workspace references a config, its provider fields are effectively immutable. The reason is that data already encrypted under the config still needs that config in order to be decrypted.